An AI assistant that remembers earlier interactions, the preferences it has learned and the knowledge it holds is more capable for it. Carrying that memory from one session into another also brings new needs for data protection. Anthropic's guide "Zero Trust for AI Agents" counts this among the security considerations of agentic systems and calls the trait context persistence.